Lucía maintains a nightly script for a research lab that walks through a saved list of workspaces and checks one service account's role in each. One morning, a single workspace on the list comes back with HTTP 400 while the rest succeed.

One thing to check is whether that workspace was archived. Get Service Account Workspace Member, an endpoint of the Claude API's beta organization API, returns 400 for archived workspaces:

```
GET /v1/organizations/workspaces/{workspace_id}/service_accounts/{service_account_id}
```

If the lab did archive it, Lucía can drop that `workspace_id` from the list or have the script handle the 400 without stopping. An archived service account produces a different status, 404, so the two cases can be handled separately. The script authenticates with an `org:admin` OAuth access token, not an Admin API key.